**A valuation range, not just a point estimate**

One number from one method is not enough to pass. A valuation needs low, base and high values, built from two or more methods that include discounted cash flow and comparable companies, under a weighting that is both appropriate and explained. It also needs Bull/Base/Bear scenario analysis, completed sanity checks, and a documented rationale for every assumption. Together these form the "Overall Valuation Quality Checks" of Task 3 (Valuation Analysis) in the initiating-coverage skill, published in the anthropics/financial-services repository.